A university's research computing lead is ending a pilot in which one lab group had its own installation setting for a Plugin. Before she deletes it, a lab manager asks what his people will get afterwards, since several of them also belong to a teaching-staff group.

She uses the Remove Plugin Installation Setting endpoint of the Claude Enterprise Plugins API, sending `DELETE /v1/organizations/plugins/{plugin_id}/installation_settings/{target}` with the lab's RBAC Group ID (prefixed `rbac_group_`) as `target`. Once the group's own setting is gone, its members fall back to the Plugin's organization-wide setting or to the settings of the other groups they belong to. Those other groups are therefore worth checking before she answers the lab manager. The Plugin must be organization-owned, and the request needs an Admin API key with the `write:plugins` scope.